In a fitness coaching app, one Claude call feels slow: the one that writes the weekly plan. The developer wants to time only that call. Adding a timer to the shared client would fill the logs with durations for every other feature.

The Anthropic Python SDK can add middleware, a function that runs around the HTTP send, to one request without changing the client. Call `with_middleware()` ahead of the request. Here `logging_middleware` and `timing_middleware` are the developer's own middleware functions:

```python
client = Anthropic(middleware=[logging_middleware])

message = client.with_middleware(timing_middleware).messages.create(
    model="claude-opus-5-6",
    max_tokens=1024,
    messages=[{"role": "user", "content": "Write a weekly running plan"}],
)
```

The weekly plan request runs both the logging and the timing middleware. Other requests made directly on `client` run only the logging middleware, since `client` itself is left as it was.